It is late in an on-call shift, and Aisha, a site reliability engineer, has a terminal open and a member ID copied from an internal log. She wants to see who that member of the company's Anthropic organization is without writing a program.

One curl command against the Claude API does it. The Get User endpoint, in the beta organization API, returns a member by user ID. Aisha stores the ID in the shell variable `USER_ID`, keeps her API key in `ANTHROPIC_API_KEY`, and runs:

```bash
curl https://api.anthropic.com/v1/organizations/users/$USER_ID \
    -H 'anthropic-version: 2026-10-21' \
    -H "Authorization: Bearer $ANTHROPIC_API_KEY"
```

The shell expands `$USER_ID` into the URL path. The first header is the optional `anthropic-version` string, and the second carries the key as a bearer token. A 200 response prints the member as JSON, with values such as the name, email and role.